Eight tools held the scattered information: Google Workspace, Slack, Notion, Affinity, Sigma, Webflow, Typeform and Canva. Having access to it was never the issue; pulling the data together and drawing insights across those platforms was slow and fragmented, even after ad-hoc dashboards, new Slack channels and consolidated reporting were tried. That is how Partner Jackie Vullinghs described the biggest operational pain point at Airtree, a venture capital firm, in the period before it adopted Claude Cowork, Claude's agentic tool for non-technical knowledge work.